For an example of a team of agents doing M&A research behind a chat-first interface, Anthropic's Code with Claude workshop materials include a sample built on the Claude Managed Agents API. It works entirely with fictitious companies and fictitious financials, and it is labeled "Not maintained and not accepting contributions." The sample is called Deal Desk, and it lives in the `production-ready-agent/` folder of `anthropics/cwc-workshops` on GitHub, the repository of materials from Anthropic-run workshops.